To stop Claude's file tools from reading outside your working directories while excusing one folder, such as `/opt/shared/reference-docs`, start Claude Code v2.1.315 or later like this:

```bash
claude --settings '{"permissions":{"blockReadsOutsideWorkingDirectories":true,"blockReadsExemptPaths":["/opt/shared/reference-docs"]}}'
```

The first key switches the read block on, and the second names the absolute path to exempt. Because `blockReadsExemptPaths` is a Host only key, the command passes it with `--settings`, one of the routes through which such keys take effect. It won't apply alongside `--restricted`, nor in background sessions from v2.1.323.